**New to Claude Tag here. People keep mentioning its "memory." What is Anthropic actually storing under that name?**

Memory is the set of notes Claude saves while working in your Slack workspace, and Anthropic stores it for each paired workspace. It comes in three parts. First, Claude saves notes for each channel. Second, it saves workspace notes, which it draws from public channels. Third, every direct-message conversation gets its own separate notes.

Don't confuse memory with session transcripts, which Claude Tag stores as a different kind of data. A transcript records the work of one thread, channel, or direct message, while memory is only the notes Claude saved.